**`include_archived` on List Federation Issuers**

`include_archived` is an optional boolean query parameter of the Claude API's List Federation Issuers endpoint, `GET /v1/organizations/federation_issuers`. It controls whether archived issuers are part of the results. The default is false, so a plain request excludes them. Passing `include_archived=true` adds archived issuers to the listing. As with every call to this endpoint, an OAuth access token with the `org:admin` scope is required, not an Admin API key.

```
GET /v1/organizations/federation_issuers?include_archived=true
```